At least 3 attempts, by different methods, across a minimum of 2-4 weeks: these are the numbers for trying to reach a trial participant before treating them as lost to follow-up (unreachable after missing scheduled visits). The study records must show the date, time, method and outcome of every try. These requirements appear in the protocol text that Anthropic's clinical-trial-protocol skill, part of the anthropics/healthcare repository, has Claude draft for subsection 7.3.